An architecture firm has years of site-visit notes that it wants turned into tidy punch lists, and the job can run over a weekend. Its developer has used several Claude Opus versions and needs to know which costs least when requests are processed asynchronously in bulk.

The Batch API handles that kind of work at half the standard token price. Rates are quoted per MTok, meaning per million tokens:

- Claude Opus 5.6 and Opus 5.5: $2 input, $10 output.
- Claude Opus 5, 4.8, 4.7, 4.6 and 4.5: $2.50 input, $12.50 output.
- Claude Opus 4.1 and Opus 4: $7.50 input, $37.50 output.

Both models in the last line are retired, with exceptions. Opus 4.1 remains on Claude Models on Google Cloud (Google managed) and Bedrock, while Opus 4 remains only on Claude Models on Google Cloud (Google managed). Opus 5.6 and 5.5 are the cheapest choices here.